A script for a comic-book inventory assistant prints the job's status in a loop, and the word `pending` never changes. The loop keeps reading the object that it received at creation.

The job is a Claude Managed Agents dream (research preview on the Claude API), which reorganizes a memory store asynchronously, so its current state has to be fetched again by ID. In the Python SDK, `client.beta.dreams.retrieve(dream.id)` does that:

```python
while dream.status in ("pending", "running"):
    time.sleep(10)
    dream = client.beta.dreams.retrieve(dream.id)
    print(f"status={dream.status} input_tokens={dream.usage.input_tokens}")
```

Reassigning `dream` is the fix, because the loop condition then tests the newly fetched `dream.status`. Each pass waits 10 seconds and also prints `dream.usage.input_tokens`. The loop exits on any status other than `pending` or `running`, so check afterward whether the dream is `completed`, `failed` or `canceled`.